**Scope of Structured Outputs v2**

Structured Outputs v2, which Claude Opus 5.6 and Claude Sonnet 5.6 use, drops the API's guarantee that a response matches the developer's schema, and the change covers two features. One is JSON outputs and the other is strict tool use. According to Anthropic's changelog entry of Dec 21, 2026, neither feature keeps the schema-match guarantee on these two models.